**Ratings that ignore how the system is deployed**

Kenji is the architect of a warehouse inventory tool reachable only from the internal network. He has been keeping a spreadsheet where he re-rates each reported vulnerability by hand, because the code alone doesn't show who can reach the service.

Claude Security, in beta on Enterprise plans, has a place for that knowledge. Each project keeps a threat model, a record of how the code is deployed, who can reach it and which risks are accepted. Claude rates the severity of every finding against it, and the team can edit and correct it. Kenji opens the project's Resources tab, edits the threat model to describe the internal-only deployment, and adds documents such as his architecture docs. Claude uses both to decide what to flag and how to rate it.